# How to create a cloud environment that reaches one host (Claude Managed Agents, Python)

This procedure builds a network-restricted environment for Claude Managed Agents, which is in beta. The example is a support agent that reads a customer's ticket, looks up the order, consults a help center and drafts a reply.

**1. Work out which hosts the agent needs.** The order lookup is run by your own application, so it requires no entry. Files, memory stores and GitHub repositories that you attach need none either, because the agent keeps access to them whatever the host list contains. Only the help center remains, which the agent reads with `web_fetch`.

**2. Vet each candidate.** A host belongs on the list only if you operate it or trust it. Stay away from `*.` wildcards and from shared-hosting domains where anybody can publish.

**3. Create the environment with explicit networking.**

```python
environment = client.beta.environments.create(
    name="support-agent",
    config={
        "type": "cloud",
        "networking": {
            "type": "limited",
            "allowed_hosts": ["help.example.com"],
        },
    },
)
```

Include the `networking` object every time you create an environment, since a request without it might end up `unrestricted`. The host list is named `allowed_hosts` in Python, `allowedHosts` in the Java and PHP SDKs, and `AllowedHosts` in C# and Go.

**4. Replace live sessions after any later tightening.** When you narrow an environment that is already in use, a session in progress can hold on to the earlier limits until it finishes. Stop those sessions and start new ones.